A commercial assembled from several generated clips has to look like the same person in the same place, sound like the same voice, and tell a story across its cuts. QuickDesign's skill assigns each need to its own layer. Looks (identity, wardrobe, location aesthetic, lighting feel) are held by the reference image; voice character is held from segment to segment by passing `--reference-audio`; and meaning at the cuts comes from a planned three-beat storyline, the narrative arc. The skill's `narrative-arc.md` file describes these three layers as connected.